**Worked Example: Reviewing a Pull Request on a Miro Board**

Suppose a developer using the Miro plugin for Claude Code wants pull request (PR) 123 reviewed visually. Her Miro workspace is already connected, which the plugin requires first.

She shares a board URL and types a prompt taken from the plugin's marketplace listing:

```
Review PR 123 on the board
```

The request is ordinary language and names no skill. The plugin's custom skills each handle one kind of task, and the right one loads automatically from what she describes. The plugin also takes care of authentication, permissions and board formatting on its own.

The skill for this job is /miro-code-review, which can turn any pull request into a visual code review on a board. The review consists of a file-changes table, architecture diagrams and summary docs, and it is linked back from the PR.

If she later wants a separate document written on the canvas, /miro-doc is the skill for that. For a structured table, the skill is /miro-table. She would ask for either in the same way, by describing what she needs.

The listing suggests three other prompts that she could try on her boards: "Summarize the board [board URL]", "Create a flowchart for the login flow" and "Extract specs from the board".